**Troubleshooting: three member reports from Claude Desktop in Claude for Government**

**"Web fetch fails in my Code session."**
Check whether the member's network blocks `api.anthropic.com`. Code sessions in Claude Desktop used to contact that host before fetching a page, so fetches failed where it was blocked. Claude for Government release 2026.09.08.1 fixed this by removing that contact. The fix has two conditions: the app must be Claude Desktop 1.37937.0 or later, and it must have been restarted. A member on a qualifying version who still sees the failure should restart the app first.

**"Advanced file analysis in Chat is off for me."**
Look at the app version. Release 2026.09.02.1 made a breaking change so that the "Advanced file analysis in Chat" setting, under Config > Product availability, applies only on Claude Desktop 1.14271.0 or later. Version 1.13576.0 is the only earlier one that had the feature, and on that version it is off until the app is updated. Updating the app is the remedy.

**"I signed in somewhere new and another sign-in ended."**
The member may have gone over the limit on active app sign-ins. Release 2026.09.04.1 set that limit at 6 in each app, replacing a limit of 3 that was shared across the Claude apps. It also changed which sign-in is dropped. A new sign-in over the limit signs out the one closest to expiring, where the earlier rule signed out the oldest. The sign-in that ended is therefore not always the first one the member made.